**Q: Tracing is already switched on in our Claude Code managed settings, so Claude Desktop on third-party (3P) should export traces automatically, right?**

Not on Claude Desktop 1.52386.0 or later. When `otlpEndpoint`, the address of your OpenTelemetry collector, is set, the `otlpTracesEnabled` key alone decides whether chats, tasks, and Code sessions export traces. If the key is unset or `false`, traces stay off even when Claude Code's own settings on the device turn tracing on, and that includes managed settings.

To get traces, which are in beta, set the key in the Claude Desktop configuration:

```json
{
  "otlpTracesEnabled": true
}
```